A per-process counter is enough to generate the MCP App supersession election key in a demo. That key is the server-minted value that decides which widget copy stays active in a Claude conversation, and in TypeScript the counter looks like this:

```ts
let callSeq = 0;
// inside the tool handler
const seq = ++callSeq;
```

A production server should instead derive the key from something durable, such as a database row ID or a version number on the underlying record.